A developer at a travel agency has been asked to connect an internal staffing tool to Zoom. Before she writes any code, she wants a trustworthy list of the calls available for forecasts, schedules and agent groups.

The Zoom plugin, kept under `partner-built/zoom-plugin` in Anthropic's knowledge-work-plugins GitHub repository, has such a list. Its rest-api skill includes the reference file `workforce-management.md`, an endpoint inventory for the Zoom Workforce Management API. Each entry gives an HTTP method, a path, a summary and an operation ID.

She can trace the list to its origin, because the methods and paths are generated from the `paths` object of the official Zoom API Hub OpenAPI document, a machine-readable description of the API:

```
https://developers.zoom.us/api-hub/workforce-management/methods/endpoints.json
```

The reference file names that JSON document as its canonical source.